Every week, a construction firm's director asks three project leads where things stand, then waits while someone assembles an email. He wonders whether executives elsewhere have found a different way to get their answer.

Seth Hain, SVP of R&D at the healthcare technology company Epic, described one at Anthropic's "The Briefing: Enterprise Agents." Epic's access-to-care team, which works with customers on getting patients scheduled with the right specialist from the start, had built a shared Claude project to talk through what was happening across its customers. Hain said that whenever he asked that team for a status update, what came back was a link to a Claude conversation that answered his question. In his words, Claude was "functioning as part of the team, not just as an assistant."